Setting `store.allow_unencrypted_credentials` to `true` lets a self-hosted Claude Managed Agents server on `store.backend: postgres` start with no credential encryption key. Without that key, `store.credentials_encryption_key`, the server writes credentials to the database in plain text. The default is `false`, under which a missing key prevents startup. The `true` value doesn't remove the need for a key when any of these applies:

- The database has had a key at any point.
- The deployment uses Docker Compose.
- `git.allowed_hostnames` is set.
- OAuth credentials are stored without a secret manager.